**Q: If I delete the whole `inference_data_privacy` block from my `anthropic_beta_workspace`, I believe the storage stays attached and the plan shows nothing. Have I got that right?**

Yes. In the Anthropic Terraform provider, Terraform manages only the members of `inference_data_privacy` that you set on an `anthropic_beta_workspace`. Take one member out of the configuration, or the entire block, and the workspace keeps the values it has while Terraform plans no change. Removing the lines therefore doesn't detach External Storage. Detaching is an explicit setting: set the member, such as `transcripts_storage` or `safeguards_storage`, to `{ internal = {} }`. With zero data retention, set `safeguards_storage` to `{ none = {} }` instead.